# Porting guide: moving EFS status code between SDK languages

A team that offers Enterprise Frontier Safeguards (EFS) to its customers through Claude Platform may read user profiles from services written in several languages. The fields mean the same thing everywhere, but their spellings differ.

| Item | Default name | Other spellings |
| --- | --- | --- |
| EFS status | `programs.efs` | `Programs.Efs` in C# and Go |
| Eligibility marks | `policy_attestations` | `policyAttestations` in Java and PHP, `PolicyAttestations` in C# and Go |
| Empty status | `null` | `None` in Python and Rust, `nil` in Ruby, `Optional.empty()` in Java |

**Port the betas along with the names.** To read the status, retrieve the individual user profile with no beta whose name starts with `user-profiles-`, since some of those betas drop `programs` (`Programs` in C# and Go) from the response. To confirm a mark, which is the platform's record that a customer is eligible, retrieve the profile with the `platform-efs-attestation-2026-11-05` beta. A port that forgets this beta might receive empty attestations, and that response can't confirm a mark.

**Keep the type check loose.** A mark made in the Claude Console might carry the type `unspecified`. It counts, so a Go or Java rewrite that discards it would lose a valid mark.

**Preserve the meaning of empty.** Whether it arrives as `nil` or `Optional.empty()`, an empty status occurs when the organization isn't set up for programs or the customer isn't marked as eligible. It doesn't reveal whether Anthropic declined the profile. A decline of a marked user profile normally reads `rejected`. When a marked customer's status is still empty after a fresh read and a confirmed mark, the question goes to the Anthropic account team.